**Forum answer: "I deferred all my tools and got a 400 mentioning defer_loading"**

*Question:* My Claude API inventory agent should start with no tools and gain them one at a time. I set `defer_loading: true` on everything, and the first request failed.

*Answer:* A request can get that 400 error when every tool is deferred. Declare at least one tool without the flag.

Don't plan to switch the flag off later, either. On models with preserved thinking, toggling `defer_loading` counts as changing `tools`, which can invalidate Claude's earlier thinking and fail the prefix check. A deferred tool stays outside Claude's context and that check until a message or tool search result refers to it. Before that point you can add, edit, or delete it. After it, those edits are changes.

Since you know your tools up front, list them all on request one, defer the ones for later, and offer each by name in a system message placed after the newest user message:

```json
{
  "role": "system",
  "content": [
    {
      "type": "tool_addition",
      "tool": { "type": "tool_reference", "name": "reorder_stock" }
    }
  ]
}
```

A `tool_removal` block naming the tool withdraws it. Send either beta header, `inline-tools-2026-09-15` or `mid-conversation-tool-changes-2026-07-01`.

If a tool you never anticipated turns up, you have two routes:

- With `inline-tools-2026-09-15`, use the other shape of the `tool` field, `"type": "tool_definition"`, whose `definition` holds `name`, `description`, and `input_schema`. One system message can carry references and definitions side by side, and that mix requires this header.
- On a platform lacking that header, put the tool last in `tools` with `defer_loading: true`. That addition isn't a change. Then offer it by name under `mid-conversation-tool-changes-2026-07-01`.